Anthropic's directory review is the check that a submitted Claude plugin goes through before it's listed in the directory. A plugin bundles skills, MCP connectors, commands, and agents for use with Claude. Every version of a directory plugin gets automated validation and a security scan. The checks have a limit: they don't cover a plugin that you add from a marketplace URL or upload yourself, so add those only from sources you trust.